**Reference card: where Claude's cache diagnostics is offered**

Cache diagnostics tells a developer where a request diverged from the previous one, which explains an unexpected prompt cache miss. It is requested per call, by sending `/v1/messages` a `diagnostics` object.

| Question | Claude API | Claude Models on Google Cloud (Anthropic managed) |
| --- | --- | --- |
| Available in the Messages API? | Yes | Yes |
| Which models? | All models | All models |
| How do I verify that two requests share a workspace? | Compare the `anthropic-workspace-id` header on both responses | Compare the workspace ID in both request URLs |

**API surface.** The Messages API is the only place to use the feature. Managed Agents lists cache diagnostics as not available.

**The workspace row.** The object's `previous_message_id` field must name a response from the same organization and workspace as the new request. The place to verify this differs: it is a response header on the Claude API and part of the request URL on Google Cloud.

**Data handling status.**

- Zero data retention (ZDR): Eligible (qualified), with restrictions applying to Covered Models.
- HIPAA: Not eligible.

**Minimal opt-in (Python SDK).** Passing `None` opts in on a first turn that has nothing earlier to compare.

```python
client = anthropic.Anthropic()

response = client.beta.messages.create(
    model="claude-opus-5-6",
    max_tokens=1024,
    cache_control={"type": "ephemeral"},
    system="You are an AI assistant analyzing a large document. <document>...</document>",
    messages=[{"role": "user", "content": "Summarize section 1."}],
    diagnostics={"previous_message_id": None},
)
```

On the following turn, `response.id` becomes the value of `previous_message_id`.